Creating marketing campaigns is the stated purpose of one plugin in the Claude marketplace: Intuit Mailchimp. A person looking through the marketplace for help with campaign work will find it under the tagline "Create marketing campaigns," alongside an "Add to Claude" link and a list of the tools it provides, such as generate-image and apply-theme.